When a clause has drifted, the commercial-legal plugin in Anthropic's Claude for Legal proposes a playbook update through a scheduled agent called playbook-monitor, and the pending proposals are reviewed and approved by running `/commercial-legal:review-proposals`. Two more scheduled agents bring the plugin's total to three. The weekly sweep of the renewal register is done by renewal-watcher, and signed agreements with deviations are surfaced each week by deal-debrief.